**Q: My off-by-a-few slice left some summarized turns behind the summary block. No 400, so harmless?**

It isn't harmless. With on-demand compaction on the Claude API (beta `compact-2026-09-04`), messages that were already summarized can pass without any error when they're re-sent after the `compaction` block. Removing them is the client's job.

Leftovers cost you in two ways. The model reads that content twice, first in the summary and then verbatim. And on a model with preserved thinking, where replayed thinking blocks are verified against the conversation before them, the thinking inside those leftover messages and the thinking after them becomes invalid. Fix the slice so that it drops exactly the messages the compaction request carried, keeping nothing from that range.